Omar maintains an open-source API server. New contributors struggle to get set up, releases need notes, and he wants Claude Code to follow the project's code style without being told each time.

The `claude-automation-recommender` skill, in the claude-code-setup plugin of Anthropic's anthropics/claude-plugins-official repository, suggests custom skills to create, each with an invocation mode stating who calls it. For code style it suggests **project-conventions**, which is Claude-only. API routes point to **api-doc** with an OpenAPI template, invocable by both Claude and the user. Six are user-only: **create-migration** (validation script) for database projects, **gen-test** (example tests) for test suites, **new-component** (templates) for component libraries, **pr-check** (checklist) for PR workflows, **release-notes** (git context) for releases, and **setup-dev** (prereq script) for onboarding.

Users invoke skills via `/skill-name`, so once Omar creates **setup-dev**, a contributor runs it as `/setup-dev`.